**What belongs on a prompt review checklist for Claude Fable 5.2?**

*I inherited a folder of prompts tuned for older Claude models and don't know where to look first.*

Six areas deserve a pass, because Claude Fable 5.2 shows these behaviors without any change to your code:

- **Thinking:** in Anthropic's testing, lines asking for less thinking didn't stop it at `medium` effort and above.
- **Finishing:** on long, multistep tasks, a turn sometimes ends with work remaining.
- **Code ownership:** what the prompt says about who owns the code matters.
- **Updates:** long runs of tool calls can pass with little user-facing text.
- **Subagents:** how much it delegates depends on your harness and tasks.
- **Style rules:** it follows them closely, so a hard sentence-length limit can make prose choppy.